A lecturer in labor economics wants to show students whether people are increasingly handing whole jobs to AI or still mostly working alongside it, and whether that balance has moved.

Anthropic's 2025 Economic Index tracked directive conversations, in which users delegate complete tasks. Over eight months, their share rose from 27% to 39%. This marked the first time automation usage exceeded augmentation. The 2026 State of AI Agents Report describes the shift from augmentation to automation as accelerating and says enterprises are moving toward full task handoff. It leaves the cause open: the change could come from improving model capabilities or from users learning to trust delegation. The lecturer can present the trend as measured and its driver as unresolved.